Tutoring sessions at an online math school happen all evening, exactly when teachers want hundreds of homework sets graded. Worried that grading agents would use up the slots that student conversations need, a developer postponed every grading job until 3 a.m. Both workloads run on the same self-hosted Claude Managed Agents server.

The grading job is a dynamic workflow (beta): an agent writes a script that starts many agents, and the server runs it in the background. Workflow agents are counted on top of the server's other turns. With `scheduler.max_concurrent_turns` at its default, one server can run up to 128 workflow agents alongside 128 other turns, so graders don't take from the count available to tutoring.

Both groups do run on one server. If grading runs often approach 128 agents, give each server 4 vCPUs and 8 GiB of memory, plus 1 GiB with the Files API.